Before building a spreadsheet of her game studio's access groups, operations coordinator Hannah asks the platform engineer which columns she can expect from Terraform.

The engineer is using the `anthropic_beta_rbac_groups` data source, a block that reads existing groups, from the Anthropic Terraform provider, which is in public beta. It returns RBAC (role-based access control) Groups in a list called `items`, and every entry has six read-only attributes:

- `created_at`, when the group was created
- `id`, the group's ID
- `name`, the group's name
- `role_ids`, the RBAC Role IDs attached to it
- `source_type`, how the group was created
- `updated_at`, when the group was last updated

Five of these are strings, while `role_ids` is a list of strings. Since all six are read-only, Hannah can report on them, but the engineer cannot set them through this data source.